# How to make one rule reach every agent in a dynamic workflow

Suppose a Claude Managed Agents (beta) agent summarizes hundreds of product reviews with dynamic workflows. The agent writes a workflow, and a run of it splits the work into phases and threads. You want each agent in the run to quote the review it relies on. The workflow writes the prompts for its agents, so your rule has to be passed along to them.

**1. Put the rule in the system prompt with a relay instruction.**

```text
Every claim must quote the review it comes from.
State this to every agent word for word.
```

**2. Apply it to the existing agent.** Call `agents.update()`. The agent keeps its ID, and because the update changes something, a new version is created. New sessions that pin no version use it. Sessions created earlier stay on the version they started with, so test in a fresh session.

**3. Move the pins.** Change any version pinned in your code to the new one. If another agent lists this one in `subagents.predefined_agents` or `workflows.predefined_agents`, the listed version stays in use until you update that other agent and send the list again, naming the new version or no version.

**4. Check the result.** After a run, ask the agent to print its workflow. This is a paid turn, and the text is the agent's own copy, not a record. Search it for the rule's words, such as "quote the review".

**5. Read the definitions.** Look at how the workflow's prompts define words like "confirmed" or "passed". A rule can arrive intact while "confirmed" means something looser than you intended.